A freelancer who has already sorted out invoices may also have expenses to organize or projects to keep track of. Those records can become spreadsheets too, each with features chosen for the situation at hand. Claude handles these cases as well as invoice data: expenses and project tracking are both examples of records it can organize into spreadsheet files built around the way someone works.